# Design note: reading a two-arm `claude plugin eval` result

Claude Code's `claude plugin eval` measures what a plugin contributes by running each case, by default, in two arms. One arm loads the plugin, and the other is the no-plugin baseline. The summary's `W/OUT` column belongs to the baseline, and `Δ` compares the plugin's runs against it. Three outputs of this design are easy to misread.

**A failed grader under a perfect score.** A grader is a pass/fail check on what Claude produced. A run can score 1.0 while one of its graders reports `passed: false`. In a two-arm run this is intended: that grader is left out of the score, and its `scored` field says so with the value `false`.

**A dash where numbers belong.** If a case shows `—` for both `W/OUT` and `Δ`, check whether one of its runs ended on an API error, which prints exactly that in a two-arm run.

**A failing command with only passing cases.** The stderr warning "ended on an API error and scored 0 without grading" counts baseline runs along with plugin runs. Passing is never decided by baseline scores, so the cases can all pass while the exit code is still non-zero.

For the last two, locate the error text. The JSON result from `claude plugin eval . --json` separates it by arm:

| Arm | Path |
|---|---|
| With the plugin | `cases[].arms.with[].error` |
| Baseline | `cases[].arms.without[].error` |

In a run without `--json`, the same information ends the run's progress line, after `error:`. Fix the reported cause, then run the suite again.